**Shutting down old runners so they stay down**

Deleting the pods of a Deployment won't clear out Claude Code self-hosted runners, since Kubernetes creates replacements; set the Deployment to 0 replicas. Runners launched by the `spawn-runner` hook, Jobs for example, need stopping as well. All of this happens after the orchestrator is stopped and before the Agent Proxy's egress rule goes on (the self-hosted proxy is in public beta), and it cuts off active sessions. For runners on VMs, the equivalent is this command on every machine, with the name of your own unit:

```bash
sudo systemctl disable --now <runner-unit>
```